Nadia's platform team generates a Claude Code plugin by running a script, and the marketplace lists it so that the script's output becomes the plugin. She set `version` in the marketplace entry, but the installed version shows a hash and her number appears nowhere.

This plugin uses the `command` source type, which has its own versioning rule. Claude Code always derives the version from what the command produced, and it ignores the marketplace entry's `version` for command sources. The result takes one of two forms:

* A 12-character hash on its own, when the plugin's manifest sets no version
* `<manifest version>-<hash>`, when the manifest sets one

For a readable number, Nadia sets `version` in the plugin's manifest. With `"version": "1.0.0"` there, the computed version is `1.0.0-` followed by the hash. The hash remains in either form.